**How World Wide Technology turns Claude prototypes into company tools**

World Wide Technology (WWT) is a privately held technology solutions provider, and Anthropic's case study of the company describes a division of labor that grew up around Claude. Business teams prototype the tools they need in Claude. IT then takes the prototypes that prove themselves and hardens them into enterprise applications.

Engineering is what allows this arrangement to scale. WWT began using Claude in February 2026, and its engineers moved then to agentic coding, meaning that Claude carries a coding task through many steps instead of suggesting one line at a time. Those same engineers are the people who harden business prototypes for company-wide use. A tool that begins inside a single team can therefore reach every employee who needs it.

Greg Schloemann, VP in WWT's AI Transformation Office, regards speed along this path as the biggest win from Claude: WWT gets from idea to prototype to production much faster than it otherwise would.

Two sales tools illustrate the route. Market scan is a research tool for preparing customer conversations. WWT had tried and failed twice to build it, and the third attempt succeeded because business teams shaped it with Claude. The case study reports that sales engineers arrived at customer meetings already briefed by market scan. The second tool is a pre-sales application that business users mostly built with Claude, and WWT was taking it through security review when the case study was written. The case study expects that more sellers will gain a new way to engage their customers as the application reaches more of the company.